**My understanding is that Cyera staff are using Claude to get to work that was technically always theirs but that they never had hours for. Have I got that right?**

That matches what Joe Tustin, Cyera's Principal Technologist for Applied AI, reported. In his words, "People are finding it's not that it was never part of their job, but that they never had time to do that part of their job." So the tasks in question already belonged to the role, and the missing piece had been time. Tustin added a personal impression about enjoyment. Once employees reach the point where they are creating things because they're having fun, he thinks they enjoy it a lot more.